**Q: I want the Claude Cookbook's Slack data analyst bot to write its analyses in a different style. Where in the Slack code do I edit the prompt?**

The prompt isn't in the Slack code. The analysis style comes from the system prompt of the Claude Managed Agents agent, which is defined in the companion notebook `data_analyst_agent.ipynb`. Swap the system prompt there and re-run that notebook. Doing so creates a new agent and saves its ID to `.env` for the bot to pick up. The bot's Python setup code reads the saved values like this:

```python
load_dotenv(override=True)

ANALYST_AGENT = {
    "id": os.environ["ANALYST_AGENT_ID"],
    "version": int(os.environ["ANALYST_AGENT_VERSION"]),
}
```

The bot passes that `id` and `version` when it creates a session for a Slack thread.